The held-back test slice belongs to the optional three-way split of eval cases in hill-climbing a Claude-powered app. If a run chose that split, the slice is run when the loop ends, at the reporting stage. Only two versions are scored on it: the baseline, which is the starting point, and the winner. The other variants tried along the way are not run against it.